**Q: I'm deep in a long Claude Code conversation, and random little questions keep popping into my head, like what some shell flag means. I hate cluttering the thread with them. Do I need a second terminal?**

A second terminal isn't necessary. Claude Code has a built-in command for this, `/btw`, which asks a quick side question without adding it to the main conversation.

The side question also doesn't consume context. The context window is the total text the model can hold at once (your prompts, Claude's replies and the files it has read), and older content gets compacted or dropped when it fills. An ordinary prompt takes up part of that window, whereas a question asked through `/btw` leaves it for the main task.